Faster responses from a Claude model can come from several adjustments: picking a suitable model, selecting an effort level (the thinking depth set through `effort`), shaping the prompt, and streaming the output. Claude Haiku 5.5 is rated Fastest in comparative latency against Claude Fable 5.2, Claude Opus 5.6, and Claude Sonnet 5.6, which matters for the model choice. Anthropic collects these techniques in its Reduce latency guide.